A travel planning startup has two components: a live chat on the Messages API and an itinerary builder on Managed Agents. The team is choosing between the Claude API and Claude Platform on AWS, and asks whether replies stopped by safety checks are reported on both, and for which models.

The two platforms have the same support for streaming refusals, where a safety classifier stops a response as it streams. On the Claude API and on Claude Platform on AWS, they are available for the Messages API and in beta for Managed Agents, and both cover all models. The chat detects one by `stop_reason` `"refusal"` at the end of the stream. The itinerary builder detects one when `stop_details.type` or `stop_reason.type` on the `session.status_idle` event is `"refusal"`. The team should note the beta status of the Managed Agents part on either platform.